A streamer's Discord bot lives in a public community, and curious viewers keep messaging it and receiving approval codes. Everyone who should have access already has it, so he wants the replies to stop.

In the Claude Code Discord plugin from Anthropic's claude-plugins-official repository, the `dmPolicy` setting governs DMs from senders who are not on the allowlist. The codes come from the default value, `pairing`. He can change it:

```
/discord:access policy allowlist
```

Under `allowlist`, messages from unlisted senders are dropped silently and get no reply. It is intended for cases where everyone who needs access is already listed, or where pairing replies would attract spam.

The third value, `disabled`, would go too far for him. It drops everything, including messages from allowlisted users and from guild channels.